Which brands and categories are doing well on the site, and how did the last search test turn out? Gareth, a category buyer at a furniture retailer, asks these questions often. The retailer runs its site search on Bloomreach, and he wants to see whether Claude can reach the relevant data.

Through Loomi Connect, a plugin in the Claude marketplace, Claude has read access to Bloomreach Search merchandising, catalogs, categories, and performance data. The plugin's tools include:

- `get_autosuggest_results`
- `get_discovery_api_requests`
- `get_discovery_brand_performance`
- `get_discovery_category_performance`
- `get_discovery_category_performance_table`
- `get_discovery_experiment_report`
- `get_discovery_media_rule`
- `get_discovery_multi_slot_customizations`

Gareth needs a Bloomreach account with Loomi Connect enabled, and he signs in via Bloomreach SSO. His existing IAM permissions set the boundary, which means that Claude can only see the data his Bloomreach user is already allowed to see.